Start is the usage tier assigned to every new organization on Claude Platform on AWS. A usage tier pairs rate limits with a monthly spend cap, and an organization can advance to a higher one automatically as it builds a history of paid AWS Marketplace invoices. The badge on the Claude Console **Rate limits** page is no guide to the current tier, because it shows **Custom tier** for every organization on Claude Platform on AWS.